Claude Enterprise supports Microsoft Purview sensitivity labels, which Anthropic's announcement also marks with the abbreviation MIP. Anthropic lists this support among the security and compliance items on its Claude Resources page, under the title "Claude Enterprise supports Microsoft Purview sensitivity labels (MIP)." The plan named for the support is Claude Enterprise.